Tracking has gaps between devices and between channels, and because of them the data used to credit marketing touchpoints for conversions is never complete. The exact wording, "Cross-device and cross-channel tracking gaps mean attribution data is always incomplete", appears in the performance-report skill of Anthropic's Marketing plugin, published in the GitHub repository anthropics/knowledge-work-plugins.